Which configuration goes into the final confirmation run of a cost-reduction search for a Claude-powered app depends on one test made after prompt tuning. A cheaper model-and-effort pairing takes the slot when it both passes and costs less than the current choice. Failing either condition leaves the current choice in place, and no further pairings are explored. This deliberately limited, single-cell check is the post-prompt-climb re-probe, Step 4 of the search order.